**Where to catch a mismatched pair of models**

An admin screen in a shift-scheduling product lets staff choose the agent's working model and its consulting model from two dropdowns. The developer needs to know at which moments a bad combination shows up.

Claude Managed Agents (beta) checks the pairing between an agent's model and its advisor, the model that the primary thread consults mid-turn, at three points:

1. **Saving the agent:** an invalid pairing is rejected with a 400 validation error.
2. **Creating a session:** it is rejected with a 400 validation error again.
3. **Starting each consultation:** if the pairing is no longer valid, that consultation fails and the session continues.

The first two cases belong in the app's request error handling. The third doesn't stop the session, since the agent carries on after a generic failure notice. Valid pairings follow the advisor tool's model compatibility table. On Amazon Bedrock, advisor models are unavailable.